Customer-managed encryption keys (CMEK) for Claude Enterprise are a feature that changes who holds the key protecting certain stored Claude data. An eligible Claude Enterprise organization can use CMEK to encrypt certain new data at rest, meaning data in storage, with a key kept in the organization's own cloud account. That key takes the place of one that Anthropic manages. Chats, projects, and files are examples of the data covered. The feature applies to eligible organizations and to certain new data, not to every account or to everything stored.